Anyone checking the terms under which the self-hosted Claude Managed Agents server software is licensed can open https://www.anthropic.com/legal/self-hosted-managed-agents-license. The software in question is the server that you run when you host the Managed Agents service yourself, alongside your own sandboxes. Its license is titled "Software License Agreement: Claude Managed Agents Server".